Claude Mythos models are supported by the beta advisor feature on the Claude API but are not listed for it on Claude Platform on AWS. The advisor feature lets an executor model consult an advisor model mid-generation. On the Claude API, the Messages API and Managed Agents each list Claude Mythos 5.2, Claude Mythos 5.1, Claude Mythos 5 and Claude Mythos Preview. On Claude Platform on AWS, neither of those APIs lists any Mythos model.